**Q: How do I read the "Availability" column in Anthropic's BAA tables for Claude Code and Cowork?**

The tables apply to a Claude Enterprise organization with the HIPAA configuration applied, the setting that brings local-mode Claude Code and Cowork under the Business Associate Agreement (BAA). Each Availability cell begins with one of three values:

- **Available:** members can use the feature with no action from an Owner. A feature inside Cowork or the Code tab, however, becomes available only after an Owner turns on Cowork or the Code tab.
- **Off until an Owner turns it on:** the feature is off by default, and an Owner can enable it in Organization settings.
- **Not available:** the feature is off, and no setting turns it on.

Availability doesn't imply BAA coverage, which has its own column.